**Saved Claude's XML response to a file and the opening `<report>` tag is missing. I put that tag in the `Assistant` turn of my request. Bug?**

That is expected. Starting the `Assistant` turn with your own text is prefilling, and the response continues from that text without repeating it. The complete document is your prefill followed by the response, so join the two before saving.

With a prefill ending in `<metric name=` and a response beginning with `"total_revenue">$842,567.00</metric>`, the joined line reads:

```xml
<metric name="total_revenue">$842,567.00</metric>
```

All of this applies only to models that support prefilling. Claude 4.6 and later models and Claude Mythos Preview do not; on those, use system prompt instructions, or structured outputs where supported.